Why would a Keycloak administrator want to hear from the operator of a self-hosted Claude Managed Agents deployment ahead of an upgrade? The reason is that the deployment's workload authorization grants stop succeeding at Keycloak when certain values in them change, and they keep failing until the realm is edited to match. One fix is in the users' identity provider links and the other is in the client profile. The two values to ask about are `sub`, which the links hold, and `platform`, which the profile enforces.